Switching a film-review site's login link to `class="claude-button-dark"` made its padding, border and rounded corners vanish. The cause lies in how the CSS of the Claude button (Claude Platform OAuth, a beta that can change and might not suit production) is split.

The `.claude-button` class carries the layout and by itself produces the light button. It defines the colors as four CSS variables: `--claude-button-fill`, `--claude-button-fill-hover`, `--claude-button-text` and `--claude-button-border`. The dark class does nothing except give those variables new values:

```css
.claude-button-dark {
  --claude-button-fill: #141413;
  --claude-button-fill-hover: #262624;
  --claude-button-text: #FAF9F5;
  --claude-button-border: #73726C;
}
```

For a dark button, the element needs both classes:

```html
<a class="claude-button claude-button-dark" href="/auth/claude">
  <!-- inline Claude logo SVG -->
  Log in with Claude
</a>
```